**Tool search with `defer_loading: true` protects the prompt cache**

Tool search can load a deferred tool inline, which gives Claude API applications a way to bring in a tool mid-conversation without editing the tools array. Declare the tool with `defer_loading: true` from the first request and let tool search load it. The approach replaces adding the tool to the array later: a tool prepended to the tools array is the likely cause when the prompt cache breaks after a mid-conversation addition.